**Q: Can someone show me the curl command for making Anthropic trust GitHub Actions tokens? I have an Admin API key ready to go.**

The Claude API call is Create Federation Issuer, but your Admin API key won't work for it, because this endpoint doesn't accept Admin API keys. Here is the request:

```bash
curl https://api.anthropic.com/v1/organizations/federation_issuers \
    -H 'Content-Type: application/json' \
    -H 'anthropic-version: 2026-10-21' \
    -H "Authorization: Bearer $ANTHROPIC_API_KEY" \
    -d '{
          "issuer_url": "https://token.actions.githubusercontent.com",
          "name": "github-actions"
        }'
```

The variable is called `ANTHROPIC_API_KEY`, but its value must be an OAuth access token with the `org:admin` scope. You get one from `ant auth login --scope org:admin` or from a workload identity federation rule. The call registers GitHub Actions as a federation issuer, meaning an OIDC identity provider that your organization trusts for workload identity federation.